**`providers.google.dataControls` in the Anthropic TypeScript SDK**

`client.beta.userProfiles.providers.google.dataControls` is the beta namespace for a user profile's Google data controls. The `retrieve` method reads them with a GET request, and the `update` method changes them with a POST request. Each takes the user profile ID first, targets /v1/user_profiles/{user_profile_id}/providers/google/data_controls, and returns `BetaGoogleManagedDataControls`. The `{ ...params }` argument stands for the request parameters object.

```ts
client.beta.userProfiles.providers.google.dataControls.retrieve(userProfileID, { ...params }) // GET
client.beta.userProfiles.providers.google.dataControls.update(userProfileID, { ...params }) // POST
```